Feature-length films pass through a subtitle translation tool that asks Claude Fable 5.1 for one long JSON list of lines. Occasionally the list ends mid-entry. A teammate recalls a rule about budgeting double the expected length and proposes adopting it.

That rule wasn't written for this model. The tool uses structured outputs, the Claude API feature that takes a JSON schema for the response. Within Anthropic's troubleshooting guidance for cut-off JSON, three notes describe only models later than Claude 5.5: the note on leaving room for twice the output, the note on output that the response doesn't return, and the note on stopping before the limit.

Claude Fable 5.1 has a version number of 5.5 or lower, so none of those three describes it. The team should set them aside while diagnosing the truncation, and revisit them if it moves to a model later than Claude 5.5.